Third-party plugin marketplaces in Claude Code are left out of background auto-update by default, while `claude-plugins-official` and most other official Anthropic marketplaces are included by default. To have a third-party marketplace and the plugins installed from it refreshed in the background, add `"autoUpdate": true` alongside `source` in its `extraKnownMarketplaces` entry:

```json
{
  "extraKnownMarketplaces": {
    "security-plugins": {
      "source": {
        "source": "git",
        "url": "https://git.example.com/security/plugins.git"
      },
      "autoUpdate": true
    }
  }
}
```